**Q: I contribute to three Claude Platform workspaces. What's the recommended `ant` setup so I'm not logging out and in all day?**

Give every workspace its own named profile. An interactive login token covers one organization and at most one workspace, so a single profile can't span all three. Log each one in with `ant auth login --profile <name>`. No separate creation step is needed, since the command creates the profile when it doesn't exist yet.

```sh
ant auth login --profile research
ant auth login --profile support
ant auth login --profile billing
```

Pick the matching organization and workspace in the browser each time. A login that names a profile also makes it the active one, so afterwards run `ant profile activate <name>` for the profile you want as the default.